The "you seem to be offline" banner in a journaling app never appears, although its Python twin, a desktop script, detects dropped connections fine. The TypeScript version checks errors from the Claude API in the same order as the script, with the general class ahead of the connection class.

The class hierarchy differs between the two Anthropic SDKs. In TypeScript, `APIConnectionError` is a subclass of `APIError`, so an earlier `APIError` check swallows it. The working order is:

```typescript
if (err instanceof Anthropic.NotFoundError) {
  // 404
} else if (err instanceof Anthropic.RateLimitError) {
  // 429
} else if (err instanceof Anthropic.APIConnectionError) {
  // show the offline banner
} else if (err instanceof Anthropic.APIError) {
  // anything else
}
```

In Python, `APIConnectionError` is a sibling of the status-error class, which is why `except anthropic.APIConnectionError` can safely come last, after `except anthropic.APIStatusError`.